At a fabrication plant, the scheduler relies on two awkward systems: an ERP on a server in the building that nothing outside can reach, and a program that a staff developer wrote years ago without documenting it. The custom-connector skill in Anthropic's Claude for Manufacturing plugin has a route for each. An on-prem system behind a firewall with no external reachability goes to Tier 7 of the skill's access ladder, a scheduled export, and Claude is told not to design around a VPN the customer hasn't agreed to. Genuinely undocumented homegrown software goes to Tier 4, a read-only database view, or to Tier 7. For that software, the skill tells Claude to expect the customer's own developer to be the only reliable source of truth.